A tool that takes one required string, a city, is declared to a Claude Managed Agents (beta) agent as a dictionary in the `tools` list of the Python create call:

```python
tools=[{
    "type": "custom",
    "name": "get_weather",
    "description": "Get the current weather for a city.",
    "input_schema": {
        "type": "object",
        "properties": {"city": {"type": "string"}},
        "required": ["city"],
    },
}]
```

In the Claude Agent SDK, the same tool needed two pieces. The first was the decorator `@tool("get_weather", "Get the current weather for a city.", {"city": str})` on the function, and the second was `create_sdk_mcp_server("weather", "1.0", tools=[get_weather])` registered under `mcp_servers`. Both are replaced by the single `"type": "custom"` entry.